The 25-child-thread limit in Claude Managed Agents (beta) caps how many child threads a session can have at a time. A child thread is any session thread other than the primary thread, which does not count toward the 25. Idle threads do count until you archive them. Two kinds of thread are exempt: advisor consultation threads and the threads of a workflow run.